An infrastructure engineer sets up a fresh, isolated VM and tries to kick off a Claude Code job in the background with approvals off. The command is refused:

```bash
claude --bg --permission-mode bypassPermissions
```

What's missing is her acceptance of the `bypassPermissions` warning dialog, which asks the user to accept responsibility for actions taken without permission checks. A background session honors that acceptance when it's recorded in user or managed settings. With no acceptance recorded, the command above is refused.

She fixes it by accepting the dialog in an interactive session first: she runs `claude --permission-mode bypassPermissions` and accepts. Claude Code then sets `skipDangerousModePermissionPrompt` to `true` in `~/.claude/settings.json`, and she can start the background session again.